`ant auth login` leaves an access token on your computer that the Claude SDKs and the `ant` CLI pick up without help. An SDK client created with no arguments uses the token; in the Java SDK, create the client with `fromEnv()`. One exception applies: when `ANTHROPIC_API_KEY` is set, the SDK and the CLI use that variable and don't look for a CLI sign-in.